The skill-creator skill in Anthropic's financial-services repository supplies sample questions for Step 1 of its process, where concrete examples of a new skill's use are gathered. For an image-editor skill they include "What functionality should the image-editor skill support? Editing, rotating, anything else?", "Can you give some examples of how this skill would be used?" and "What would a user say that should trigger this skill?" It advises against asking too many questions in a single message, to avoid overwhelming users. The most important questions come first, with follow-ups as needed.